**First time configuring pytest. Which files do I create or change so `httpx` points to `httpx2` during tests for `anthropic` Python SDK 1.x?**

Two pieces are involved. SDK 1.x uses `httpx2`, a fork of `httpx`, and the alias has to run before `respx`, `pytest-httpx` or your test modules load. Start with a small module:

```python
# tests/_alias_httpx.py
import httpx2

httpx2.alias_httpx()
```

Then have pytest load it as an early plugin:

```toml
# pyproject.toml
[tool.pytest.ini_options]
addopts = "-p tests._alias_httpx"
pythonpath = ["."]
```

Include both settings. If the project keeps its pytest configuration in `pytest.ini`, `setup.cfg` or `tox.ini`, the equivalent settings work the same way there. When `addopts` already has a value, add `-p tests._alias_httpx` to it and keep the existing options rather than overwriting them.